For a quick comparison of `baseline` against `v1` of a Claude app, one static page is often enough: a summary for each variant, plus a table of cases that sorts and lists prompt, tags, split and each variant's primary metric. Reading a transcript means following the link to its trace file, and the page draws no charts. The Claude API skill always has the tool for this `report.html` on hand, the lite builder `build-report-lite.mjs`.